`anthropic.Timeout(60.0, read=5.0, write=10.0, connect=2.0)` shows the granular form of a timeout in the Anthropic Python SDK. After the leading value, the keywords `read`, `write` and `connect` each take a number of their own. The object is handed to the `timeout` argument of the Claude API client. That argument also accepts a bare float, which the SDK reads as seconds.

```python
import anthropic

client = anthropic.Anthropic(
    timeout=anthropic.Timeout(60.0, read=5.0, write=10.0, connect=2.0),
)
```